**Once a host's rule is gone from a Claude Tag Bundle, who gets the final say on whether Claude can connect to that host?**

Three things decide together: the domain entries that remain, the credentials, and the environment (the sandbox that Claude works in). A domain entry is the allow or block rule that you deleted, and removing it doesn't automatically mean "blocked."

Access can grow after either kind of deletion, because the environment might permit requests that the entry was stopping. That is expected for a block entry, but it also applies to an allow entry. An entry that allows only some methods or paths causes unmatched requests to its host to be refused, and that refusal depends on the entry. The Claude Tag API is a beta available only to Claude Enterprise organizations.